**Learning agent assembly on a familiar domain first**

Moving from the guided demo to a support or SRE agent in Anthropic's agent-sdk-workshop repository changes two things: the subject matter and the way the agent is built. The workshop lets you take on the building method first. You pick tool categories and sub-agents and edit the system prompt for the company-briefing agent, which is already familiar, and the new domain comes afterwards. This bridging step is the `00-warmup` breakout.